Priya maintains a monorepo and starts Claude Code at the repository root. The `packages/app` folder has its own skills, commands, and agents, and she wants Claude to use them. She wonders whether she also has to grant Claude permission to read that folder.

She doesn't. A subdirectory of the working directory is already covered by file access, so running `/add-dir` on it only loads that subdirectory's skills, commands, and agents:

```text
/add-dir packages/app
```

Before loading anything, Claude Code resolves any symlinks in the path and checks that the directory's real location sits inside the working directory. If Claude Code can't work out that real location, it loads nothing and says so. Priya's ability to read and edit files in `packages/app` is the same either way.